Resuming an interrupted configuration of the Claude Office add-in depends on a record of what was already done. The wizard `/claude-for-msft-365-install:setup` therefore has Claude write down each command it runs along with captured output such as IDs and URLs, grouped under a fresh `## Run — <timestamp>` heading per run. At the start of a later run, Claude is instructed to look for that record, read it first when present, and skip steps that are complete. The file lives on the admin's desktop at `~/Desktop/claude-for-msft-365-install-setup.md`.